**Falling back to the built-in safety check while a gateway is being fixed**

An admin whose LLM gateway can't yet pass the model provider's Auto mode review through can have Claude Code's built-in safety check judge Claude's actions instead. This is a temporary measure: that check ends on February 16, 2027, for every organization, so the arrangement should last only until the gateway meets the requirements. One side effect is that shell commands in **Manual** mode are no longer reviewed. In Claude Desktop, the way to do it is to turn off server-side Auto mode checks by giving `inferenceGatewayAutoModeServerChecks` the value `false`.